**Hi! We have the unified HIPAA configuration and turned on the combined chat and Cowork experience. Now a few teammates can't start Cowork tasks on their own computers. Did we break something?**

Nothing is broken. That combined experience is called unified Claude, and once it's on for a member, their new tasks run in the cloud. They can no longer start a new task in Cowork (local mode), which is Cowork in Claude Desktop on the member's computer.

If some people in your Claude Enterprise organization need to stay on Cowork (local mode), give them a custom role that doesn't include unified Claude.